**`BetaAnalyticsConnectorGroupBy` (Claude API, beta organization Analytics)**

`BetaAnalyticsConnectorGroupBy` sets the dimension to group connector activity by in the Claude API's beta organization Analytics API. It accepts `"product"`, `"rbac_group_id"` or `"user_id"`. Artifact activity is grouped by the same three dimensions, which are defined for that purpose in a separate type, `BetaAnalyticsArtifactGroupBy`.

```
BetaAnalyticsConnectorGroupBy = "product" or "rbac_group_id" or "user_id"
```